**New to this API. What's inside each item of `model_breakdown` in the Claude Code usage report?**

Three fields appear in every item: `model`, `estimated_cost` and `tokens`. The `model_breakdown` array is the part of a record from the beta endpoint `GET /v1/organizations/usage_report/claude_code` that splits token usage and cost by model. One entry looks like this:

```json
{
  "estimated_cost": {
    "amount": 186,
    "currency": "USD"
  },
  "model": "claude-opus-5-5",
  "tokens": {
    "cache_creation": 2340,
    "cache_read": 8790,
    "input": 45230,
    "output": 12450
  }
}
```

`model` is a string naming the model used. `estimated_cost` pairs an `amount`, given in minor currency units such as cents, with a `currency` code. `tokens` holds four separate counts for that model.